"How enterprises are building AI agents in 2026" is an article that Anthropic published on December 9, 2025, summarizing the 2026 State of AI Agents Report. Behind the report was a survey of over 500 technical leaders, drawn from across industries and company sizes, which Anthropic ran in partnership with the research firm Material. The survey covered two questions: how organizations were deploying AI agents at the time, and where they saw opportunity ahead.